**Hiding controls that a model does not support**

Yusuf's desktop app has a model picker with an effort slider and a speed toggle. He maintains a hard-coded table of which model supports what, and it falls out of date. The app is built on the Claude Agent SDK for TypeScript.

The SDK's model info reports these capabilities. Version 0.2.49 added `supportsEffort`, `supportedEffortLevels` and `supportsAdaptiveThinking` so that consumers can discover what a model supports. Version 0.2.69 added `supportsFastMode` to `ModelInfo`, indicating whether a model supports fast mode. Yusuf can show the slider based on `supportsEffort`, fill it from `supportedEffortLevels`, and show the toggle based on `supportsFastMode`.

To display what is in effect, he can call `getSettings()`. Version 0.2.72 added an `applied` section to it with the runtime-resolved `model` and `effort` values.